**Assembling a message from three results and a sentence**

Given an answer to a `wait` call, outputs from two slow jobs and a line typed by the user, only one placement is fixed: the user's text goes after all three results. The three may be arranged freely among themselves. If one of those outputs is final and its job later emits a stray log line, that line is discarded, never sent. Both rules govern late results, the follow-up `tool_result` blocks of async tools on the Claude API.